Luis, a computer science student, wants his small Claude project to look up his GitHub repositories. He has only a laptop and figures he'll have to host the tool program somewhere online before his app can reach it.

He doesn't need to. In the Model Context Protocol (MCP), the most common setup runs both the MCP client and the MCP server on the same machine, where they communicate through standard input/output. The MCP server is the program that provides the tools, here a GitHub MCP server. The MCP client is the bridge to it, held inside his application server. Luis runs the GitHub MCP server locally on the laptop, and his client talks with it in both directions over standard input/output. Running locally is the usual arrangement and not the only one, because MCP also works over HTTP, WebSockets and other network protocols.